`config/detekt/detekt.yml` holds the configuration for detekt, the static analysis tool used in the anthropics/anthropic-sdk-java repository, and it takes the form of an allowlist. Custom Java-interop rules in `anthropic-java-detekt-rules` complete the configuration. Findings that already existed in the code are baselined per module, and those baselines are kept under `config/detekt/`.